Google Cloud (Anthropic managed) exposes the Claude API's beta Delete a Memory endpoint through `claude.googleapis.com`. The URL names the Google Cloud project, the `global` location and the workspace, and then places the memory path after `/invoke`. The bearer token is the output of `gcloud auth application-default print-access-token`:

```bash
curl https://claude.googleapis.com/v1/projects/$ANTHROPIC_GOOGLE_CLOUD_PROJECT/locations/global/workspaces/$ANTHROPIC_GOOGLE_CLOUD_WORKSPACE_ID/invoke/v1/memory_stores/$MEMORY_STORE_ID/memories/$MEMORY_ID \
    -X DELETE \
    -H 'anthropic-version: 2026-10-21' \
    -H 'anthropic-beta: agent-memory-2026-07-22' \
    -H "Authorization: Bearer $(gcloud auth application-default print-access-token)"
```